Net saving, for a standing directive in a Claude prompt, is a subtraction. A standing directive is an instruction included in every request. Take the cost reduction produced by the behavior it changes, then deduct what its own tokens cost, since they are sent each time. Those tokens should be priced at the real cache-adjusted rate, and the price of a cache read differs by model. The directive is worthwhile as a cost measure only when the remainder is positive.